For a month, the maker of a homework-hint app switched its homepage between domains without complaint from the Claude Console. The day after he submitted it for approval, the same kind of edit was refused, with no offer to verify the new domain.

The difference is the status of his Linked billing app, part of the Claude Platform OAuth beta. In **Testing**, the Console checks for proven domains, those whose control the organization has shown with a DNS record, only at publish time. While the status is **In review**, the homepage and every redirect URI that isn't local (`localhost`, `127.0.0.1`, `[::1]`) must already be on his organization's proven domains. Otherwise the Console refuses the change and doesn't ask him to prove a domain. To move to the unproven one, he waits until the review ends.